**How can I tell whether Claude's preserved-thinking check is even running on my requests before I start counting breaks?**

Use the `--self-test` mode of the probe script `drop_block_probe.py`. Preserved thinking means that each `thinking` block's `signature` records the system prompt, tools and earlier messages that produced it, and the Claude API checks that prefix when the block is sent back. The self-test runs one conversation that is broken on purpose and confirms that the API reports the break. Run it against your target model, which must be one with preserved thinking, such as Claude Fable 5.2 or Claude Opus 5.5. Until it passes, a count of zero breaks could simply mean that the check never ran, so hold off on trusting any measurement of prefix breaks.